**Quick architecture check: which piece enforces Claude Tag domain entries, the Bundle or the sandbox network? We may host the environment ourselves later.**

Agent Proxy enforces them. A domain entry is an allow or block rule stored in a Claude Tag Bundle, and it applies only to requests that pass through Agent Proxy. Traffic that takes another route is neither allowed nor blocked by the entry.

That matters for your hosting plan. Once the environment is one that you host, entries take effect only if its sessions send their requests through an Agent Proxy, for example a self-hosted Agent Proxy that you run. Entries are managed through the Claude Tag API, which is in beta and available to Claude Enterprise organizations only.